A forecast for a sports-equipment retailer's sizing assistant comes out 10 percent low on both prompts and replies. The assistant runs on Claude Opus 4.6 under reserved capacity, and its shared request template includes `inference_geo: "us"`.

That setting selects US-only inference. On Claude 4.6 and later models, each input token and each output token of such a request draws 1.1 tokens from Priority Tier capacity, the per-minute token allowance of an existing commitment. The rates at which tokens burn down that capacity reflect relative pricing, and US-only inference is priced at 1.1x on those models.

A Claude API request with 2,000 uncached input tokens and 500 output tokens therefore counts as 2,200 input and 550 output. The developer should apply the 1.1 multiplier to both sides of the forecast. Priority Tier commitments are no longer sold, and service tiers are legacy.